**Bedrock InvokeModel ignores my `anthropic-beta` header**

*Same header works on the Claude API. On Amazon Bedrock InvokeModel, nothing. Why?*

InvokeModel doesn't look for Claude beta names in a header. It reads them from the request body, in an array called `anthropic_beta`, with one beta name per element. This fragment of an InvokeModel JSON body lists two:

```json
{
  "anthropic_beta": [
    "thinking-binding-controls-2026-08-01",
    "mid-conversation-tool-changes-2026-07-01"
  ]
}
```

Don't join the names into a single comma-separated string there; commas are the convention for the header form. The names themselves match those on the Claude API, though a platform may not accept every beta, so check each one. Note that Amazon Bedrock has two behaviors: Claude in Amazon Bedrock on `bedrock-mantle` endpoints does use the `anthropic-beta` header, while InvokeModel uses the body.